`platformOverrides` is an object inside an entry of `managedMcpServers`, the Claude Desktop on 3P managed-configuration key that lists MCP (Model Context Protocol) servers. It has three children: `platformOverrides.win32` for Windows, `platformOverrides.darwin` for macOS and `platformOverrides.linux` for Linux. On the matching operating system, each setting in the child replaces the entry's own, and a setting that the child omits keeps the entry's value. Lists and maps are replaced, not merged, and a mistake under any operating system drops the server on all of them.

```json
{
  "name": "example-tools",
  "transport": "stdio",
  "command": "C:\\Tools\\example-mcp.exe",
  "platformOverrides": {
    "darwin": { "command": "/usr/local/bin/example-mcp" }
  }
}
```